Anthropic and Andela's webinar "Connectors: put Claude to work in the tools you use every day," scheduled for December 18, 2026, listed adding a connector among its lessons. A connector links Claude to a tool such as email, calendar, files or chat. Attendees were set to learn where connectors are found in Claude, how to add one, and how to choose which things Claude can do on its own and which need the user's approval.